**Should I treat 401s from `mcp-proxy` as a failed deployment? Setting up a Claude Enterprise MCP tunnel with Docker Compose, and nobody has clicked Connect yet.**

A `401` at that stage is expected. The `status` field in a `request completed` line of the `mcp-proxy` log is your MCP server's response, and `401` is normal before the member has signed in to the connector. Ask the member to click **Connect** on the connector in their claude.ai connector settings, then to have Claude use one of its tools. That tool call should log `200` or `202`. Any other status for the call itself, `401` included, means you need to find where the request failed.